Kwame, a QA engineer at an education software company, has heard that the process executing Claude Code sessions on the team's server quits on its own. When Claude finishes answering his first request, he opens a terminal on the server, ready to relaunch it before asking for more tests.

He can skip that step. In a Claude Code self-hosted environment (public beta, Team and Enterprise plans), the process is called a runner, and it exits by design once it is no longer running any session. Finishing a turn does not put it in that state: after the first turn the session is still attached and the runner is still up. Kwame sends the next message straight away from a machine logged in with `claude auth login`:

```bash
claude -p "add tests for the grading module" --cloud <session-id>
```